Data from different keys can get mixed in Redis when an identifier contains a colon. The Redis reference `SessionStore` adapter in the Claude Agent SDK for Python joins key parts with `:`, as in `{prefix}:{project_key}:{session_id}`, so a stray `:` inside a value may cause a collision. The risk arises only for a `project_key` or `session_id` derived outside the SDK, and such values must exclude that character. No extra check is needed for UUID session IDs or for keys from the SDK's own `project_key_for_directory()`.